**Comparing the three permission levels for apps installed from Claude artifacts**

Anthropic's "Install as app" feature, announced in beta on November 24, 2026 for Claude on Mac and Windows, lets a Claude artifact run as a desktop app. What such an app may do on the computer depends on which of three permission levels the user allows.

| Level | What the app can do |
|---|---|
| Default | Only what it would be able to do in a browser |
| App permissions | Ask to use common features that Claude can tightly control, like creating always-on-top windows, listening for global shortcuts, or sending notifications |
| Full computer access | Ask to run programs and to read, change, or delete the user's files without asking each time |

Default adds nothing beyond browser abilities. App permissions cover a controlled set of desktop features. Full computer access reaches programs and files, and it comes with a restriction on who built the app: a user can give it only to apps they made themselves or, on Team and Enterprise, to apps made by people in their organization. Anthropic doesn't review apps before they are installed, and for that reason it advises giving full access only to apps the user trusts.

A grant is also limited to one version. Permission covers only the current version of the app, so Claude asks again after every update, including an update that comes from the user's own edits. One gap remains in that check: if part of an app comes from another website, that part can change without Claude asking again.